Because one body field had no typed equivalent, a contractor building a gym membership signup flow abandoned the Anthropic Go SDK's structs and assembled the entire request as a loose map. Every documented field lost its type along the way.

The SDK lets typed and undocumented fields share a request. The documented values go in the params struct as usual, and `option.WithJSONSet()` is passed after the params to add the remainder. The `Foo` types in this illustration are made up and are not part of the SDK:

```go
params := FooNewParams{
	ID: "id_xxxx",
	Data: FooNewParamsData{
		FirstName: anthropic.String("John"),
	},
}
client.Foo.New(context.Background(), params, option.WithJSONSet("data.last_name", "Doe"))
```

The struct supplies the ID and first name. The option's sjson path, where a dot steps into a nested object, sets `last_name` within `data`. The arguments run in the order context, params, option.